`autoModeRules` is an object-typed managed configuration key that Claude Desktop v6.28899.2 (2026-11-19) added to hold Auto mode rules. It has four arrays of strings, `allow`, `soft_deny`, `hard_deny` and `environment`, and one boolean, `classifyAllShell`. For MDM deployment the key name is `autoModeRules`. In JSON, for non-MDM users or Bootstrap, it sits under `workspace`:

```json
{
  "workspace": {
    "autoModeRules": {
      "allow": ["<string>"],
      "soft_deny": ["<string>"],
      "hard_deny": ["<string>"],
      "environment": ["<string>"],
      "classifyAllShell": "<boolean>"
    }
  }
}
```